**The `claude-agent-sdk` sdist as a fallback**

The sdist (source distribution) of the Claude Agent SDK for Python has no bundled CLI. It is what users receive on a platform whose wheel was left out of a release for exceeding PyPI's per-file limit. On such a platform, this command gets the sdist:

```bash
pip install claude-agent-sdk
```

Because no CLI comes with that install, the SDK there uses a separately installed Claude Code.